**Returning to an idle container days later**

An application using programmatic tool calling on the Claude API, where Claude's code calls tools from a code execution container, can come back to that container a week after creating it. Roughly 5 minutes without activity leads to a checkpoint, and a request carrying the container ID brings the container back as long as it is under 30 days old. That limit counts from creation. It can't be read from `expires_at` in the response's `container` object, because that timestamp rolls forward over a shorter span.